**How to add the Sign in with Claude button to a web page**

These steps place the sign-in button for Claude Platform OAuth (in beta) on an HTML page. The Linked billing button has the same design and uses the same CSS.

1. Put the button's CSS, a `<style>` block that defines `.claude-button`, in the page's `<head>`. When your Content Security Policy (CSP) disallows inline styles, move the rules from that block into your own style sheet.

2. Insert the `<a>` element at the spot where the button belongs, beside your other sign-in options. Its `href` points to the back-end route that starts the sign-in. The logo's path data is omitted here and must be copied in full from Anthropic's sample.

```html
<a class="claude-button" href="/auth/claude">
  <svg xmlns="http://www.w3.org/2000/svg" viewBox="0 0 24 24" width="20" height="20" aria-hidden="true">
    <path fill="#D97757" d="..."/>
  </svg>
  Sign in with Claude
</a>
```

Because the logo is inline SVG inside the link, the button requires no Anthropic host in your CSP.

3. Pick light or dark. The markup above gives the light button. Writing `class="claude-button claude-button-dark"` gives the dark one, since `claude-button-dark` resets `--claude-button-fill`, `--claude-button-fill-hover`, `--claude-button-text` and `--claude-button-border`.

4. Check your site's existing CSS. A selector such as `.nav a` can win over the button's own styles and pull it away from the specified colors and sizes. Rewrite any rule of that kind so that it passes over elements carrying the `claude-button` class, for example `.nav a:not(.claude-button)`.